**`is_coordinated: false` and the attached-chats rule**

`is_coordinated` set to `false` identifies a classic project in the Claude Compliance API, and a classic project cannot be deleted while chats are attached to it. The project delete answers 409, with a message telling you to delete or detach all chats and try again. Delete each chat first, then repeat the project delete:

```http
DELETE /v1/compliance/apps/chats/{claude_chat_id}
DELETE /v1/compliance/apps/projects/{project_id}
```